**Q: I'm new to all this. Is anthropics/claude-cookbooks basically a set of Python notebooks for the Claude API?**

Yes. The GitHub repository anthropics/claude-cookbooks, known as Claude Cookbooks, describes itself in its CLAUDE.md file as "a collection of Jupyter notebooks and Python examples for building with the Claude API." Its README adds that the code and guides are meant to give developers snippets they can copy into their own projects. The examples are primarily written in Python, though the README says the concepts can be adapted to any programming language that can interact with the Claude API. To make the most of the examples, you need a Claude API key.